**Which citation document type fits a podcast transcript?**

A transcript is organized by speaker turns, and a parts list is organized by line items; neither is ordinary prose. If such material goes to the Claude API as plain text or as a PDF with citations enabled, the API divides it into sentences on its own. For lists, transcripts, specially formatted text, or any need for finer-grained citations, the better match is the third type, the custom content document, which skips automatic chunking and keeps the blocks as provided.